**Logging question: our gateway swaps between API keys from two different Anthropic organizations. Does anything in a Claude API response say whose key was used, or do we need our own lookup table?**

Log the `anthropic-organization-id` response header. Anthropic added it to the Claude API on February 10, 2025, and it went onto all API responses, not only those from one endpoint. Its value is the ID of the organization associated with the API key that the request used. Store that value beside each gateway log line and you can separate traffic by organization afterward. The header identifies the organization, so it won't tell apart two keys that belong to the same one.